An internal training portal runs Claude through Microsoft Foundry, on a deployment hosted on Azure. Its developer wants Claude to read linked course outlines and is about to copy a tool definition from a colleague whose project calls the Claude API directly.

The capability is the web fetch tool, which retrieves webpages and PDFs. With and without dynamic filtering (Claude running code to trim fetched content before it enters context), it is available on the Claude API, Claude Platform on AWS, Claude Models on Google Cloud (Anthropic managed), and Microsoft Foundry.

Foundry has a split that depends on hosting. Deployments hosted on Anthropic support all versions of the tool. Deployments hosted on Azure support only the basic `web_fetch_20250910`, which has no dynamic filtering, response inclusion or cache bypass. The colleague's `web_fetch_20260318` therefore does not fit, and the portal's Python request should use:

```python
tools=[{"type": "web_fetch_20250910", "name": "web_fetch"}]
```